An IT administrator, Grace, wants a script that shows which Zoom apps exist, looks closely at one of them, adds new ones and removes those nobody needs.

Four operations in the Zoom Marketplace API match these tasks, as listed by the Zoom plugin in Anthropic's `knowledge-work-plugins` repository. Two use the collection path, and two use a path that names a single app by its `{appId}`:

```
GET    /marketplace/apps           ListApps
POST   /marketplace/apps           CreateApps
GET    /marketplace/apps/{appId}   getAppInfo
DELETE /marketplace/apps/{appId}   deleteApp
```

`ListApps` lists apps and `CreateApps` creates them. `getAppInfo` gets information about one app, and `deleteApp` deletes it. Grace prefixes each path with the base URL `https://api.zoom.us/v2`. The plugin advises checking each operation's Zoom API Hub page for its exact scopes before implementation, since scopes are defined per operation.